While writing the picker menu for a coding assistant, Priya notices two rows with identical titles coming from one Model Context Protocol (MCP) server. Her quick fix keeps the first row and drops the second.

That fix breaks a rule of the MCP Skills Extension (SEP-2640, a Final-status proposal created 2026-04-23), which serves skills, meaning directories of agent instructions with a `SKILL.md`. Her assistant is the host, and the rows come from the server's `skills/list` result. When two entries in one listing collide on `name`, the host MUST disambiguate them rather than silently discarding one or preferring one.

The proposal's suggested method uses the path segments that differ. Skills at `acme/billing/refunds` and `acme/support/refunds` are both named `refunds`, but `billing` and `support` tell them apart. Priya keeps both rows and displays those segments, so a user can choose either skill.